An engineer testing SPIRE federation with the Claude API opens a shell on the host, runs `spire-agent api fetch jwt`, and receives no token. The cause is attestation: the SPIFFE Workload API checks the calling process, and that shell is unattested. On Kubernetes, the fix is to rerun the command, for example through `kubectl exec`, inside a pod that has the agent socket mounted and meets the registration entry's selectors. On a VM or bare-metal host, it must run as the user or process matching the `unix:` selectors. This most common verification failure reports `no identity issued`.